A shopper types "any news?" while a retail assistant is paused for a slow inventory search.

With async tools on the Claude API (on supporting models), the application stops holding Claude's `wait` call as soon as the user writes. It answers the wait call with a `tool_result` and puts the shopper's text last in the same message, after any late results (outputs of earlier slow calls). If a call stays running, Anthropic recommends adding a space and then this text to the end of the answer's `content`:

```text
If a message from the user follows that you have not answered and it needs a tool call, make that call now. Otherwise write your reply in a response with no call, even if you can only say that the work is still running. Do not call wait in that response.
```